A chart of an organization's own results does not show how those results compare with the rest of its sector. Reference lines that mark sector benchmarks, such as nonprofit donor retention rates, average gift sizes or program satisfaction scores, supply that comparison on existing charts. To get them in the Claude app, ask Claude to look up the benchmark figures with Research mode and then to draw them onto the charts.